**I used one work email on Claude for Government Web, and my Claude Desktop account is under a different one. I figured I could sign in to the old address during the import and it would sort itself out. Will that work?**

That setup doesn't meet the requirements. Importing from Claude for Government Web (the web app) into Claude Desktop has two account conditions. You must have had an account on the web app, and the work email address on that account must match the address on your account in Claude Desktop.

The import dialog shows an email address after you sign in to the web app. Confirm that it is your work address before you click **Fetch export** to download your chats and projects.